**Can my summarizer be both a team lead and someone else's worker?**

*It has its own `multiagent` config so it can fan out, and I'd like a second agent to delegate to it as well.*

One agent can't hold both roles in Claude Managed Agents (beta). Once `multiagent` is set on an agent, no other agent can put it in a roster, the set of agents a coordinator delegates to. It also can't appear in another agent's `workflows.predefined_agents`, the list of existing agents that a dynamic workflow run can use.

Changing the block's type doesn't get around this, since the restriction applies to either of the two `multiagent` types. For the worker role, use an agent that doesn't have `multiagent` set, such as a separate summarizer agent without the block.